The cache diagnostics loop in the Anthropic Python SDK tracks one variable, `prev_id`, which starts as `None` and is replaced by `response.id` at the end of each turn. The miss type is read only after two `None` checks.

```python
import anthropic

client = anthropic.Anthropic()
SYSTEM = "You are an AI assistant analyzing a large document. <document>...</document>"

messages = []
prev_id = None

for user_message in ["List the chapters.", "Explain chapter 1.", "Explain chapter 2."]:
    messages.append({"role": "user", "content": user_message})

    response = client.beta.messages.create(
        model="claude-opus-5-6",
        max_tokens=1024,
        cache_control={"type": "ephemeral"},
        system=SYSTEM,
        messages=messages,
        diagnostics={"previous_message_id": prev_id},
    )

    if (
        response.diagnostics is not None
        and response.diagnostics.cache_miss_reason is not None
    ):
        print(response.diagnostics.cache_miss_reason.type)

    messages.append({"role": "assistant", "content": response.content})
    prev_id = response.id
```

Cache diagnostics is the Claude API feature that reports where a request diverged from the previous one.